**Q: I wrote both our ceiling and our policy in the openshell-policy quickstart, and the proof passes. That means the agent's traffic is verified safe, right?**

It does not. In the `openshell-policy` reference in anthropics/claude-quickstarts, a policy that proves inside its ceiling (the signed limit on network access) allows no binary, host, port, method or path that the ceiling does not allow, for the rule shapes NVIDIA OpenShell's prover models. The proof says nothing about query strings, headers, bodies or traffic after an upgrade, and nothing about what the agent did with an allowed request.

Your authorship is a separate problem. The proof compares two files, so it is worth as much as the distance between their authors. A ceiling written by the person who writes the policy, or equal to the policy, proves nothing.